**The Modal deployment in "Hosting your agent" is behind an auth gateway like the others, right?**

I assumed every tier in that Claude Cookbook recipe had something in front checking callers, so I was about to paste my Modal URL and the full curl example into a public issue.

**Answer:** Hold off on that. Tier 1 (Docker) and tier 3 (Kubernetes) assume an authenticating gateway sits in front of the Claude Agent SDK agent, but tier 2 (Modal) has none. To compensate, the Python deploy script `modal_app.py` creates a fresh bearer token on each deploy and hands it to the container as `AGENT_AUTH_TOKEN`:

```python
auth_token = secrets.token_urlsafe(32)
modal.Secret.from_dict({"AGENT_AUTH_TOKEN": auth_token})
```

Nothing else gates the public URL. The curl example that the script prints contains both the URL and the token, and the two should never be shared together.